The worked example in the initiating-coverage skill's Task 3 workflow (anthropics/financial-services) uses made-up figures to show how valuation-method weights are explained. DCF (discounted cash flow) analysis receives 50% on the grounds of "High confidence in projections". Trading comps receive 40% for a "Robust peer set". Precedent transactions receive 10% with the reason "M&A unlikely near-term".